**`previous_otlp_endpoint` shows `<redacted>` on one record and `<unavailable>` on another. Same thing?**

They differ in how much you can conclude. Both are possible values of `previous_otlp_endpoint` in the `org_cowork_otlp_settings_updated` activity, which the Claude Compliance API feed (`GET /v1/compliance/activities`) records when an organization's Cowork OpenTelemetry export settings are updated.

`<redacted>` tells you that an endpoint was set before the change, while its value is not recorded. `<unavailable>` tells you less: whether an endpoint was set at all is not recorded. With the first you know a prior endpoint existed, and with the second you cannot say either way. Neither should be confused with an empty string, which means the endpoint had been cleared.